**Q: How often does Claude Opus 5.5 actually call its advisor, and can I count on getting an answer every time?**

On Anthropic's internal agentic-coding benchmark, a Claude Opus 5.5 executor (the model doing the task) asked its Claude Fable 5.1 advisor (the model it consults) for 1.39 consultations per attempt and got 1.35. The earlier pairing, with a Claude Opus 5 executor, averaged around two per attempt.

An answer is not guaranteed. During the Claude Opus 5.5 runs, the advisor was turned away under load in 279 attempts, and Anthropic ran those again. Other consults timed out, and those attempts stayed in the results. The pairing ran five attempts per task, with 1,845 attempts scored.